The dual-role flag in the ai-inventory skill of Anthropic's ai-governance-legal plugin (claude-for-legal repository) is a warning about EU AI Act roles. A user who started as a deployer and substantially modifies a vendor system, by fine-tuning it on their own data, changing its intended purpose or rebranding it, may become a provider of the modified system. The skill has Claude call this out whenever the user describes any modification beyond configuration, with this tag:

```
[verify against current AI Act text — Article 25, provider obligations and substantial modification]
```